A developer who has a chart and wants Claude to answer something about it needs two things in the request: a PDF of the chart and a written question. Claude then looks at the chart using vision, through the Claude API feature called PDF support. This pairing of document and question is the method advised by the Claude Cookbook recipe on charts, graphs and slide decks from March 3, 2024. In its first example, run with `claude-sonnet-5-5` in the code, the prompt "What's in this document? Answer in a single sentence." produced a summary of four growth metrics from a Carvana annual report page.